Developers on forums often mix up Zoom's meeting links with the way the Zoom Meeting SDK joins meetings. They ask how to produce a meeting URL on a server, how an API can join a meeting, and whether the `join_url` link works with the Meeting SDK. The partner-built Zoom plugin for Claude, found in the anthropics/knowledge-work-plugins repository on GitHub, addresses this recurring confusion in its REST API skill, on a concept page titled "Meeting URLs vs Meeting SDK Joining".